Henji, the reply-drafting agent in Shahboz Ibragimov's Nakama fleet, needs as much judgment as the lead-triage agent Sabaki because every customer's email is different. It also runs more often than any other agent, all through the working day, so running it on Opus every time would be the most expensive option. As described on October 16, 2026, Ibragimov used the advisor strategy in Claude Managed Agents instead: Henji ran on Sonnet and asked Opus for advice when it reached a decision it couldn't make on its own.